**`region` in `provider_config`**

`region` states the AWS region of the Amazon S3 bucket that you register as External Storage through the Admin API for customer-owned storage in Enterprise Frontier Safeguards (beta). The value, such as `us-east-1`, has to be a region that Anthropic supports, and it has to match where the bucket is. A bucket located outside the region you gave cannot be activated: that step fails.